The PowerShell tool is a Claude Code tool for Windows that first appeared in version 2.1.84, released on March 26, 2026. At that release it was an opt-in preview, which meant that Windows users had to choose to turn it on and that it carried preview status when it was introduced.